Several pieces of the openshell-policy reference in claude-quickstarts remain unexercised, by its own architecture document's account. No demo exists for Run, the phase that holds an agent to the agreed policy, and the admission checks have never been run against the API. Another component has not been run from start to finish either: its sessions carry no budget, get archived immediately after a verdict with archive failures ignored, and use an agent with no pinned version. That component is the Claude reviewer.